Fast mode raises generation speed on the Claude API, delivering up to 2.5x higher output tokens per second. It saves nothing: tokens are billed at twice the standard prices. Quality is unchanged. In Anthropic's order for trying cost levers it comes last. For a response whose `usage.speed` is `"fast"`, the fast mode rates are the ones to use when pricing the request.